Archera, which offers a connector in the Claude marketplace, describes itself as a free platform and an AWS partner. The platform is used to plan, buy and manage cloud commitments on AWS, Azure and Google Cloud, and it covers Reserved Instances, Savings Plans and Committed Use Discounts. In Archera's own words, it "enables companies to understand and commit to the cloud on the best terms for their business."